Imagine an MCP server set up to search internal documents and reached from Claude through a Claude Enterprise MCP tunnel. It should expose the tools that document search needs and no others, and it should require OAuth from callers. Both measures are the organization's duties, and they apply to every MCP server on the tunnel. Under the shared responsibility model, the organization, not Anthropic, is also accountable for all the content and traffic that passes through its tunnel.